**One entry for both TypeScript proxy setups**

A proxy may read the Claude API key from `X-Api-Key`, or it may add the credential itself so that the client holds none. The Anthropic TypeScript SDK v1 (API version `2026-10-21`) handles both with the same `defaultHeaders` entry. In the first case it sits beside the hand-set header and stops the key going out a second way:

```typescript
defaultHeaders: { "X-Api-Key": apiKey, Authorization: null }
```

In the second, `"X-Api-Key": null` worked in v0 but isn't accepted in v1. The entry to use is `Authorization: null`.